**The "couldn't be loaded" message**

"This attestation may have a comment that couldn't be loaded." is a message on the Security posture page in claude.ai. It is displayed in two places: on the attestation itself and in the dialog box for attesting. In that dialog box, the **Attest** button cannot be clicked. The first thing to do is reload the page and try again. Do not clear the attestation in response to this message.